**How much background to give Claude**

Someone deciding how much background to put in a message to Claude should lean toward more. A bare question like "How should I reply to this?" leaves out who sent the message, what came before it and what outcome the user wants, and all of those details can be added. The prompting principle behind this is to make sure the prompt holds as much context as possible, which is one way to fix a prompt that isn't giving a helpful answer.